Chain 3 of the Claude for Manufacturing plugin, the unattended overnight run, has no approval gate. An approval gate is a point where a skill pauses for a user's yes before applying, sending, writing or publishing something. The plugin's `approval-gates.md` file gives the reason for the absence: Chain 3 writes nothing. The run does list proposals on its page for a person to accept or reject, but the file says listing a proposal on a page is not a gate.